Before closing one slow job in the middle of a conversation, check what Claude's latest response left open. If it contains an MCP connector call or a server tool call that has no result yet, the ordinary procedure for async tools on the Claude Messages API isn't the whole story. That procedure covers a `tool_result` with `status: "failed"` for a call previously marked `"running"`. This situation is also governed by a second set of rules, the ones for requests that include server tools.